Standing inside one group and standing across the whole project are tracked separately in the Model Context Protocol (MCP) community, so someone can hold either without the other. The project-wide role is called Member, while the tier that belongs to a single group is called WG Member. Interest groups mostly get by with three levels, Observer, Participant and Facilitator. When the work of such a group calls for formal decision-making, it has the option of taking on the WG Member tier as well.